**Q: We already have a privacy plugin configured. Won't the ai-governance-legal plugin cover some of the same territory?**

Partly, and its cold-start-interview skill in the anthropics/claude-for-legal repository accounts for that. When the company has a privacy plugin configured, the skill has Claude point out the overlap at the end of setup: PIAs (privacy impact assessments) and AI impact assessments often cover the same ground. Claude also notes that once both plugins are calibrated, it can flag when a use case needs both. The skill still keeps the two setup interviews apart, saying to run them sequentially if both plugins are being set up.